**Q: If Ask Aya chats get deleted after a week, NDWA can't measure its impact at all, can it?**

A: It can, though the deletion has a cost. Laura Liibbe, senior director of product at the National Domestic Workers Alliance (NDWA), told Anthropic that for a nonprofit, losing conversation data after seven days can be significant for any kind of impact analysis. Her team has worked around this by anonymizing and aggregating conversations from Ask Aya, NDWA's Claude-based support tool for domestic workers. It also does weekly monitoring to pull out themes and key impact indicators. Liibbe said the tradeoff is worth making to protect workers' data.